When an agent's side-task runs longer than 5 minutes between reads of a shared prefix, a default Claude prompt cache entry expires before it is reused. Gaps of 5 to 60 minutes, measured between request starts, are the only range in which a 2× cache write earns back its price, and the 1-hour TTL (time-to-live) exists for them. One exception applies: with Claude Fable 5.2, Claude Fable 5.1, Claude Mythos 5.2 and Claude Mythos 5.1, refreshing a 5-minute entry with a keep-alive request usually costs less.